After granting a colleague more budget, Ngozi's script makes her check by hand that the grant went through. She runs IT for a university research lab and would like the script to confirm success by itself.

The reply from the Claude API's Approve Spend Limit Increase Request endpoint (beta, `POST /v1/organizations/spend_limit_increase_requests/{spend_limit_increase_request_id}/approve`) already carries that confirmation. A successful call returns HTTP 200 with the updated request object. Two of its fields, shown here without the rest, identify the outcome:

```json
{
  "status": "approved",
  "type": "spend_limit_increase_request"
}
```

The other top-level fields are `id`, `actor` (who submitted the request), `created_at`, `period`, `resolution` (how it was resolved), `resolved_at`, `resolved_by` (who approved or denied it), `spend_limit` (the configured cap) and `spend_summary` (the member's effective-limit report row). Ngozi's script checks for the 200 and for `status` equal to `"approved"`, then stores `id` and `resolved_at`.